Olivia builds a client used by customers with different identity providers. She hard-coded a single discovery address, and for some customers the request there finds nothing.

The Model Context Protocol (MCP) specification, version 2026-07-28, has clients try several. To obtain authorization server metadata, the document describing the server's endpoints and capabilities, an MCP client sends GET requests to the authorization server, working through the OAuth 2.0 Authorization Server Metadata and OpenID Connect Discovery 1.0 endpoints in priority order. For an issuer with a path, such as `https://auth.example.com/tenant1`, the order is:

```
https://auth.example.com/.well-known/oauth-authorization-server/tenant1
https://auth.example.com/.well-known/openid-configuration/tenant1
https://auth.example.com/tenant1/.well-known/openid-configuration
```

For an issuer without a path, it is `/.well-known/oauth-authorization-server` and then `/.well-known/openid-configuration`. Once the authorization server returns its metadata, Olivia's client must check that the `issuer` value is identical to the issuer used to build the URL, and must not use the metadata if they differ.